Knitters using a pattern-writing app have cast on sweaters only to discover that Claude's instructions end at the second sleeve. Nothing on screen warned them.

The Claude Messages API reports the cause in `stop_reason`: `max_tokens` when the reply reached your limit, and `model_context_window_exceeded` when it filled the model's context window. Append a notice naming the cause so the reader knows the output is incomplete. In Python:

```python
def handle_truncated_response(response):
    text = next((block.text for block in response.content if block.type == "text"), "")
    if response.stop_reason in ["max_tokens", "model_context_window_exceeded"]:
        if response.stop_reason == "max_tokens":
            note = "[Response truncated due to max_tokens limit]"
        else:
            note = "[Response truncated due to context window limit]"
        return f"{text}\n\n{note}"
    return text
```

Claude 4.5 and later models can return the context-window value; earlier models need the `model-context-window-exceeded-2025-08-26` beta header. With Resumable Messages (beta) enabled, follow its steps instead.